After a week of prototyping an agent that drafts garden-planting calendars, a solo developer has started dozens of throwaway test runs. Because every run got a fresh container, she assumes that the record of each conversation disappears by itself once she stops using it.

That assumption is wrong for Claude Managed Agents (beta). Each run is a session, and sessions are stateful resources: their transcripts persist until you delete them. The fresh container is the sandbox, an isolated Linux container that each session receives. Sessions do not share filesystem state, but that isolation does not erase a transcript.

To clear out the test runs, she has to delete their transcripts herself. Managed Agents is also not eligible for zero data retention (ZDR), except for self-hosted Managed Agents under Legacy ZDR.